Anthropic's Claude Cowork product guide recommends asking explicitly for an ambiguity list when Claude Cowork builds a project plan from kickoff notes. An ambiguity list is a record of the points where something had to be guessed, and the guide's suggested wording for requesting it is "flag anything you had to guess." The reason given is that resolving five clarifying questions up front is faster than catching invented details later.